Suppose a reviewer reads the flagged transcripts of a Safety Case under Enterprise Frontier Safeguards (EFS) on Amazon Bedrock and finds nothing wrong. The finding still has to be written back, no later than 7 calendar days after the Case arrived, in this shape:

```json
{
  "schema_version": 1,
  "case_id": "<id from the Case file>",
  "submitted_at": "2026-12-17T19:12:40Z",
  "determination": "no_violation",
  "policy_categories": [],
  "verdicts": []
}
```

Adding fields beyond these causes the whole response to be dropped. The file is named after the Case's ID and stored in the bucket as `review-responses/CASE_ID.json`.